A platform engineer starts Claude Code through a long alias that loads his team's MCP servers, a settings file, plugins, and a fallback model. He avoids letting sessions run unattended because he assumes he would have to set all of that up again.

He doesn't have to. When `/background` (alias `/bg`) moves a conversation into a background session, shown in agent view (`claude agents`, in research preview), these configuration flags from the original launch carry through:

- `--mcp-config` and `--strict-mcp-config`
- `--settings`
- `--setting-sources`
- `--add-dir`
- `--plugin-dir`
- `--fallback-model`
- `--allow-dangerously-skip-permissions`

His MCP servers, settings, and fallback model therefore remain in effect. Directories he added mid-session with `/add-dir` carry through as well. The last flag in the list keeps `bypassPermissions` mode reachable but grants nothing new, because that mode still needs his acceptance of the bypass disclaimer on record.